Workload Identity Federation setup opens the programmatic-access install of Anthropic's MCP tunnel Helm chart (Claude Platform, research preview). You register the cluster's OIDC issuer and create a federation rule, through which the chart's setup component exchanges the cluster's projected ServiceAccount token. Note the rule's `fdrl_...` ID and place it in `values.yaml` next to your organization ID:

```yaml
api:
  wif:
    federationRuleId: "fdrl_..."
    organizationId: "00000000-0000-0000-0000-000000000000"
```